**`Join` returns `SDKERR_INVALID_PARAMETER` on Windows**

`SDKERR_INVALID_PARAMETER` from `Join` in the Zoom Meeting SDK for Windows means the join parameters are invalid. The Zoom plugin's Windows reference in Anthropic's knowledge-work-plugins repository suggests four checks:

1. The meeting number is a correct `UINT64`.
2. The meeting password is valid.
3. `userName` is not empty.
4. Strings are converted to `wchar_t*` correctly, as shown here:

```cpp
std::wstring userName = L"Bot User";
params.userName = userName.c_str();
```